The config file of a podcast-transcript tool has a dropdown where studios pick their Claude model. Every option has to return chapter markers as JSON in one agreed shape, so the maintainer needs an allowlist instead of guessing.

Structured outputs, which make Claude's response follow a supplied JSON schema, cover this need. The allowlist should hold the models that support the feature:

- Fable: `claude-fable-5-2`, `claude-fable-5-1`, `claude-fable-5`
- Mythos: `claude-mythos-5-2`, `claude-mythos-5-1`, `claude-mythos-5`, `claude-mythos-preview`
- Opus: `claude-opus-5-6`, `claude-opus-5-5`, `claude-opus-5`, `claude-opus-4-8`, `claude-opus-4-7`, `claude-opus-4-6`, `claude-opus-4-5-20251101`
- Sonnet: `claude-sonnet-5-6`, `claude-sonnet-5-5`, `claude-sonnet-5`, `claude-sonnet-4-6`
- Haiku: `claude-haiku-5-5`, `claude-haiku-4-5-20251001`

That is twenty models. Two of the IDs carry a date suffix, `claude-opus-4-5-20251101` and `claude-haiku-4-5-20251001`, and the dropdown should use them exactly as written.